**Q: Egnyte MCP server: does it work with any Egnyte domain, or only certain ones?**

Any domain, according to its listing in the Claude marketplace. The listing says the Egnyte MCP server "enables AI agents to securely search, retrieve, and analyze content stored in any Egnyte domain." That sentence covers three activities: finding content, pulling it back, and analyzing it. It also names AI agents as the users of the server. The word "securely" is the listing's own, and the listing follows it with the statement that the server enforces native permissions, compliance rules, and audit logging.